A reader who gets an answer about a PDF often wants to see the exact passage marked on the page. The Claude API's citations feature cannot supply that position by itself, because a PDF citation locates its text by page number alone. It does return the quoted passage in `cited_text`, so your own code can look for that string on the cited pages. In the Claude Cookbook's Citations notebook (Python SDK, model `claude-sonnet-5-5`), the search, the highlighting and the saving of a separate annotated file are handled by a third-party library, PyMuPDF.

```python
%pip install anthropic pymupdf --quiet
import fitz  # PyMuPDF
```